Reach is worth checking before you swap a Claude Admin API key. An existing key from claude.ai or the Claude Console that works across all organizations keeps that access, but a newly created claude.ai key is limited to your organization. Matching the wider reach takes a parent organization that includes a Claude Enterprise organization and is enrolled in Centralized Management. With both in place, make the replacement on the API keys page of admin.claude.com. Without them, each organization needs a key of its own.